**Definitions, references and hover docs in Claude Code**

Jumping to where a symbol is defined, finding the places that reference it and reading its hover documentation are examples of code intelligence. Claude Code gained a tool for features of this kind on December 19, 2025, when version 2.0.74 introduced the LSP tool, named after the Language Server Protocol.